Priya maintains a desktop coding assistant built on Claude's TypeScript Agent SDK (`@anthropic-ai/claude-agent-sdk`). Her users pick preferences in a menu, and she has been editing Claude Code's JSON settings files herself so the choices survive a restart.

For two preferences, the SDK's `Query` object, the object that `query()` returns, can do the saving. Its `updateSettings()` method writes one allowlisted key to a settings file on disk, so later sessions that load that settings source pick up the value. The value is a string, and each source accepts exactly one key:

- `"localSettings"` accepts `outputStyle`.
- `"userSettings"` accepts `effortLevel`, and requires TypeScript SDK v0.3.277 or later.

Priya can route those two menu items through `updateSettings()`. It isn't a general settings writer: a request that carries any other key is rejected, and deleting a key isn't supported.